Logs from a smart-thermostat firmware team show something odd: their patch-writing agent produces far fewer tokens on Claude Opus 5.5 than on Claude Sonnet 5.5 in one environment, and slightly more in another. One configuration sets effort to `low`; the other leaves the default.

Effort, the per-request level that trades intelligence for cost, fits that pattern. Anthropic compared Claude Opus 5.5 with Claude Sonnet 5.5 at its default, `high`, on a 478-problem SWE-bench Pro subset. At `low`, Claude Opus 5.5 used a little over half the output tokens and a little over a third of the cache reads (repeated prompt tokens billed through prompt caching). At its default, `medium`, Claude Opus 5.5 did slightly more work per task and solved about 5 percentage points more, for about twice the cost.

The team should log the effort level with every run and compare model-and-effort pairs on cost per completed task.